**Subagent edits: in the replay or not?**

They are in it. The Replay Theater mod for Claude Code puts edits made by subagents into the main turn's replay, so they appear as steps there together with the other file edits from that turn.

One detail can cause confusion. Replay Theater groups work by turn using the `turn.start` and `turn.complete` events, and it skips subagent turns when doing that grouping. Skipping those turns doesn't discard the edits: a file change made by a subagent is still included when you open the main turn's replay with `/replay` or the Replay button.